Rendering the chart and filtering for ServiceAccounts tells you which identity the setup component will use in a Helm install of Claude Platform MCP tunnels (research preview). The check matters whenever the release is called something other than `mcp-tunnel`, because Helm's `fullname` convention shapes the account name, and it belongs before the federation rule is created.

```bash
helm template <release> ... | grep -A2 'kind: ServiceAccount'
```

With both release and namespace named `mcp-tunnel`, the account is `mcp-tunnel-setup` and the rule's subject reads `system:serviceaccount:mcp-tunnel:mcp-tunnel-setup`.